The "control" skill is part of the UpHome Control plugin for Claude. It explains two things. One is how to answer questions about UpHome projects, buildings, apartments, controllers, heating zones and meters with the UpHome Control connector, the plugin component that connects to ai.up.homes. The other is how to connect that connector. The plugin as a whole is read-only and is for UpHome customers in the European Union.